**We archived the only workspace that used one of our external keys, so I expected the key to count as unused now. How does the Claude API decide that?**

Archiving doesn't release the key. An external key config (`BetaExternalKey`, in beta) has an `attachment` field that tells whether any workspace uses the config to encrypt its data. Its `type` is either `"attached"` or `"unattached"`:

```json
"attachment": {
  "type": "attached"
}
```

Both live and archived workspaces are counted, because an archived workspace's data remains encrypted under the config. Deleted workspaces are excluded. In your situation the archived workspace still counts, so the config reports `"attached"`. It reports `"unattached"` when no live or archived workspace uses it.